Hotel guests keep asking a concierge chatbot whether their room is ready, and the answer lives in the hotel's own housekeeping system. The developer wonders whether connecting Claude to such private logic is an unusual thing to attempt.

It is the most common case. The vast majority of tool-use traffic on the Claude API is user-defined tools calling into application-specific logic.

A user-defined tool is client-executed, which gives the developer three jobs. He writes the schema that describes the room-status operation and its inputs. He runs the code that queries housekeeping whenever Claude calls the tool. He returns the results so the conversation can continue. Claude's part is deciding when the guest's message calls for the lookup and which arguments to send.